**Q: Our architect is drawing up the Azure layout and assumes each Claude model needs its own Foundry resource. Is that how it works?**

No. Microsoft Foundry has two levels, and a single resource can contain one or more Claude deployments. The resource is the outer level and holds your security and billing configuration. A deployment sits inside it and is the model instance that you call through the API.

The order matters: create the Foundry resource first, then deploy each Claude model that you want within it. A model is available for API calls only after it has been deployed, so a resource with no deployments gives your code nothing to call yet. In the architect's diagram, one resource box can hold several deployment boxes.